**I'm on Windows. I assumed I could install the `ant` CLI in WSL, log in there, and then run my Claude API code from regular Windows. Is that right?**

The first half is right. On Windows you can install Anthropic's `ant` command-line tool inside Windows Subsystem for Linux (WSL) with the curl command:

```bash
curl -fsSL https://platform.claude.com/install/ant.sh | sh
```

The second half needs to change. If you sign in with the CLI inside WSL, for example with `ant auth login`, run your code inside WSL as well so that it finds your sign-in. Keep the login and the code that relies on it in the same WSL environment.